An administrator at a logistics company is asked whether a developer may let Claude respond to a third-party review bot on Azure DevOps. She hopes that limiting Claude to certain comment authors makes this safe.

The feature is a Claude Code watch, Claude's ongoing work on a pull request after `/ship`'s review or after `/steward`. During a watch, pull request comments can lead Claude to run commands and push, so developers should add only reviewers and bots that they trust. A bot is added with a command such as `/steward +my-lint-bot`.

Filtering by author isn't a security boundary, so she shouldn't rely on it as one. Her host adds a further point: on Bitbucket and Azure DevOps, Claude can act on comments from default and required reviewers even when those reviewers lack push access.